AWS Security Agent supplies the security functions of the AWS Agents for DevSecOps plugin for Claude Code. It has three responsibilities there: automated code security scanning, penetration testing and vulnerability remediation. The plugin pairs it with AWS Ops Agent, which takes on release review, release testing and operational incident response.